# Worked example: `at capacity` during a Docker Compose connect token switch

Priya runs a Claude Enterprise MCP tunnel on one Docker Compose host and is replacing its connect token, the credential that the tunnel client reads at startup. She has stored the new token in `data/connect-token`. In the same shell, from the deployment directory, she starts a second client and runs the check:

```bash
OLD=$(docker compose ps -aq tunnel-client)
docker compose up -d --no-deps --no-recreate --scale tunnel-client=2 tunnel-client
NEW=$(docker compose ps -aq tunnel-client | grep -v "$OLD")

sleep 5; docker logs "${NEW:?}" 2>&1 | grep "at capacity" ||
  { docker logs "$NEW" 2>&1 | grep "relay authenticated" && docker stop "$OLD" && docker rm "$OLD"; }
```

The output is `at capacity`. The switch runs two clients for a short time, so the tunnel has to be below its tunnel client limit. Without leaving the shell, Priya reads the logs and then force-removes the new container:

```bash
docker logs "$NEW"
docker rm -f "$NEW"
```

Next she follows the "The tunnel is at capacity" procedure. With the cause corrected, she starts over at the step that stores the new token, launches a second client, and reruns the check. This time it prints `relay authenticated`, and the command stops and removes the old client.

This host was the last install on the old token, so revoking it will disconnect nothing. Priya asks the organization's Primary Owner, since an Owner or Primary Owner performs this step. He opens the tunnel's page in claude.ai, matches the old token by its partial **Token** value, opens the three-dot menu and selects **Revoke**.